Anthropic's Enterprise AI Transformation Guide advises giving AI centers of excellence, the specialized teams that sustain and expand AI capabilities, clear accountability and cross-functional representation so that siloed thinking is prevented. Three kinds of members are named. Technical architects understand system integration and data flows. Domain experts from each major function translate business needs into AI opportunities. Data scientists optimize model performance and identify emerging capabilities.